**`mcpdo agent-help`**

`mcpdo agent-help` prints the guide that teaches a coding agent to drive `mcpdo`, the experimental Model Context Protocol (MCP) client in `@modelcontextprotocol/inspector`. With `--skill-path`, it prints the path of the installable skill file. With `--instructions`, it prints a block to append to a project's `CLAUDE.md` or `AGENTS.md`.

```bash
mcpdo agent-help
mcpdo agent-help --skill-path
mcpdo agent-help --instructions
```